Staring at an empty text box, Mei knows what she wants: a way to sort incoming recipe submissions for her cooking magazine by cuisine and difficulty. She has no idea how to phrase good instructions for an AI model.

The Anthropic Console can generate prompts automatically. The user describes what they want to achieve, and Claude writes the prompt. Anthropic says Claude applies prompt engineering techniques such as chain-of-thought reasoning in doing so, with the aim of creating "an effective, precise, and reliable prompt."

Mei therefore starts from her goal instead of from a draft. She opens the prompt generator in the Anthropic Console, describes the sorting task in her own words, and receives a prompt. She can then evaluate it with the Console's automatic test case generation.